**Should Claude read the CSV or compute on it?**

The answer settles how the file is sent. If Claude only needs to read an inventory export, or a Markdown changelog, as text, the contents can go straight into the message, or the file can be stored with the Claude Files API under an explicitly declared `text/plain` content type. If the goal is data analysis or a visualization of that inventory, the file should be uploaded for the code execution tool. The Messages API block that delivers it there is `container_upload`:

```json
{"type": "container_upload", "file_id": "file_011CNha8iCJcU1wXNR6q4V8w"}
```